**How to get into plan mode in Claude Code**

A developer who wants Claude Code to scope a big task before editing files needs plan mode, and the keyboard route there passes through another mode on the way. That intermediate stop is acceptEdits, which the first keypress activates. One more press of the same keys arrives at plan mode. The shortcut is Shift+Tab, used twice in total.